**If we tag our claude.ai projects at month end, will the whole month's spend land under the cost code?**

*We've been on Claude Enterprise a while, and finance hoped to backfill.*

No, project tags don't apply backward. A project tag, such as the tag key `cost_code` with the value `CC-4410`, counts in usage and cost reports only from the time you set it. Tag each project before work starts in it.

Gaps behave the same way. Usage that occurs while a project has no value for a tag key stays untagged in reports, and setting the tag again later doesn't fill it in. Keep this in mind before removing a tag from an active project through the Admin API for project tags, which is in beta.